Each new bucket at a brewery-supply shop gets a home-made script that switches on encryption, versioning and a public-access block. The developer is about to run it on the bucket for a Claude-based recipe-scaling helper.

He can skip it. The Terraform file for a customer-held Amazon S3 bucket with Enterprise Frontier Safeguards (EFS) already sets these, and the bucket configuration should not be edited after the apply:

- The policy statement `RequireTls` denies `s3:*` when `aws:SecureTransport` is `false`.
- `block_public_acls`, `block_public_policy`, `ignore_public_acls` and `restrict_public_buckets` are all `true`.
- Object ownership is `BucketOwnerEnforced`.
- Versioning is `Enabled`.

Default encryption uses the KMS key that the file creates:

```hcl
rule {
  bucket_key_enabled = true
  apply_server_side_encryption_by_default {
    sse_algorithm     = "aws:kms"
    kms_master_key_id = aws_kms_key.retention.arn
  }
}
```

Any tool of his that touches the bucket must connect over TLS.